Ideals is a plugin listed in the Claude marketplace, at claude.com/marketplace/plugins/vdr-ideals. Its tagline reads "Search, manage, and update your Ideals project from Claude," which names the three kinds of work it covers: finding things in an Ideals project, managing that project, and making changes to it. The listing page carries an "Add to Claude" button and a list of the tools the plugin provides.